# Who fixes it? Sorting Claude Platform OAuth failures by owner

An alert is more useful when it names the party who can act. The table assigns owners to failures in Claude Platform OAuth, a Beta Service whose endpoints and behavior can change. PAR stands for pushed authorization request, the call in which your back end submits authorization parameters and receives a `request_uri`.

| Signal | Where it appears | Who acts |
| --- | --- | --- |
| `access_denied` | Redirect URI | The person, who declined or can't approve the request |
| `server_error` | Redirect URI | The person, whom you ask to try again, because `auth.claude.com` failed to process the request |
| Error page, no redirect | Browser | Your app: the `request_uri` expired or was already used, so push a new authorization request |
| `invalid_request` | PAR or token endpoint | Your developers: a required parameter is missing or invalid, such as `state`, the PKCE challenge, or a `user_profile_id` that isn't an active user profile in your organization |
| `unauthorized_client` | Revocation endpoint | Anthropic support or your account team |
| `501` with no string `error` | PAR, token, or revocation endpoint | Anthropic, which turned the endpoint off; never retry, and for revocation contact support or your account team |

Redirect errors arrive as four query parameters: `error`, `error_description`, `state`, and `iss`. All follow RFC 6749 except `user_profile_already_linked`. That error signals a conflicting link to your app: the customer's organization is linked through another user profile, or the profile through another organization. The token endpoint also sends it when such a link forms after approval but before the code exchange.

Two qualifications apply. At the PAR and token endpoints, `unauthorized_client` means the app isn't set up for the request, and it costs you neither a code nor a refresh token. On a refresh, any response lacking a string `error`, a `501` included, goes to the separate procedure for failed refreshes.